Signs of earlier filtering or technical artifacts in single-cell RNA-seq data may appear as an abrupt cutoff in a histogram, while two peaks may point to a mixture of cell types or to quality issues. A long tail in total counts per cell is common and is dealt with by Median Absolute Deviation filtering. High heterogeneity is suggested by a wide violin plot, where a symmetric distribution should place the median line near the mean diamond. These readings are set out in `scverse_qc_guidelines.md`, in the single-cell-rna-qc skill of Anthropic's bio-research plugin.